Email Design & Copy - Automations.app, a plugin in the Claude marketplace, describes its audience in its own listing as creators, agencies, nonprofits and teams in any industry. The listing also names the kinds of email it is used to design: newsletters, launches, promotions and welcome emails, followed by "and more" to show that the list is not exhaustive.